**Model scope in a latency sweep**

Model scope, in the model x effort x thinking sweep of a measured Claude API latency search, is the current generation of the lineup, limited to what the account can call. It reaches in both directions from the model in use: those above it are included as well as those below. Models from older generations fall outside the scope, with two exceptions. One is that the project runs such a model now, and the other is that the user asks for it.